**What tools are for in the Claude API**

Tools, defined in the `tools` parameter of a Claude API request, serve two kinds of purpose. The first is workflows that include running client-side tools and functions, such as a `get_stock_price` function that the developer executes with input the model generated. The second is more general: tools can be used whenever a developer wants the model to produce a particular JSON structure of output.